`unauthenticated_email_address` is the field that holds the email address on an activity whose `actor.type` is `unauthenticated_user_actor` in the Claude Compliance API Activity Feed. This actor type applies to actions that take place before sign-in completes, with `sso_login_initiated` as an example. The field name differs from `email_address`, which is what a signed-in `user_actor` carries. The other key fields on the unauthenticated actor are `ip_address` and `user_agent`.